Tomasz is starting a tutoring app on Linux and cannot tell where his program should begin: which object opens a video call, and which one tells him that something happened in it. The Zoom Video SDK Linux API reference in the Zoom plugin, a partner-built Claude plugin, groups the answers as the core SDK classes.

The entry point is `IZoomVideoSDK`, the main singleton object, meaning a single shared instance. It handles session creation, callbacks and features. Four other core classes surround it. `IZoomVideoSDKSession` is the session information interface. `IZoomVideoSDKDelegate` holds the event callbacks for session events, which is how Tomasz's code learns what is happening. `IZoomVideoSDKUser` is the user object interface, representing a person such as a tutor or student, and `IZoomVideoSDKUserHelper` is the user management helper. Tomasz therefore looks to `IZoomVideoSDK` to create sessions and to `IZoomVideoSDKDelegate` for events.